Anthropic's Founder's Playbook says agentic AI now makes it possible for founders who have never written a line of code to use their domain expertise to build products that solve sophisticated problems. It describes how a founder can capture that expertise in Claude through extended conversations, projects and memory. The founder shares industry jargon, regulatory gotchas, edge cases, frustrations and the reasons obvious answers to the problem don't work, and the result is a structured, searchable context.